# Questions about job shape and cost in Claude Managed Agents

**My agent answers questions in a chat all day. Should each answer have an outcome?**
No. An outcome is a kickoff in which the harness grades one deliverable against a rubric. An agent that handles a stream of questions or requests takes a conversational kickoff, with no outcome per answer. The same goes for interactive jobs, such as a chat surface or a person steering the agent as it works.

**When are dynamic workflows worth adding?**
Add them when the job uses more than one agent or has many pieces: hundreds of documents to review, many sources to cross-check, or one step repeated across many items. The agent config needs this setting (YAML notation):

```yaml
multiagent:
  type: "multiagent_20261001"
  workflows: {type: "enabled"}
```

The system prompt also needs a line stating which kinds of tasks call for a workflow run.

**What do dynamic workflows mean for spending?**
Tokens are consumed by every agent in the run, which is why the session needs a budget. Budget amounts are in cents, so an amount of "500" means $5.

**I need to keep this agent's cost down. Should workflows stay off?**
Yes. Leave dynamic workflows off when cost has to stay low, and also when the job is simple.

**Do async tools affect cost as well?**
They can add cost. In return, the agent goes on working and responds to messages while its tool calls are running, and a waiting approval holds up only the call it concerns. Async tools can be turned off.